The TypeScript and C# Anthropic SDKs, used on their own, handle a replaced Linked billing access token differently from other clients (Claude Platform OAuth, beta). Within a few minutes of a refresh, the Claude API answers `401` to a request bearing the customer's earlier OAuth token. A client can respond by reading the sandbox's credentials file again and resending with the new token. In these two SDKs the request fails instead. Send it one more time, because the following request uses the new token.